To learn whether a Windows machine already has an administrator policy for Claude Code, an administrator inspects both the file system and the registry. This check comes before adding a key for Claude Desktop on third-party (3P), and Claude Desktop's own policy locations are not the ones to search. The policy, called Claude Code managed settings, may be stored as a file at `C:\Program Files\ClaudeCode\managed-settings.json`. In the registry, it is the `Settings` value under `HKLM\SOFTWARE\Policies\ClaudeCode`.